The MCP Governance Working Group does not receive, investigate, or adjudicate individual Code of Conduct incident reports in the Model Context Protocol project. Its link to incidents is meant to be indirect. Once the reporting and handling path is formalised, the body that handles individual incidents is to share aggregated, anonymised trend reports with the group, which will use them to inform policy revision.